A developer's tabletop-RPG campaign builder asks one agent to invent the geography, factions, history and monsters of a whole world. All four jobs share one context and run one after another, so users wait, and faction politics leak into the monster descriptions.

Multiagent orchestration in Claude Managed Agents (beta, header `managed-agents-2026-04-01`) is built for complex work like this. The agent that a session runs coordinates other agents inside that same session. They can act in parallel, and each has its own isolated context, which helps output quality and can also shorten the time to completion.

The setup goes in the `multiagent` block of the agent's definition:

```json
{
  "multiagent": { "type": "multiagent_20261001" }
}
```

This type is not available on Amazon Bedrock, where the block takes only the `coordinator` type.